**`managed-agents-2026-04-01` stops at the memory store endpoints**

`managed-agents-2026-04-01` is the beta header value for `/v1/agents`, `/v1/sessions` and `/v1/environments` on the Claude API, but `agent-memory-2026-07-22` replaces it on `/v1/memory_stores`. Endpoint-specific beta headers can't always be combined, and these two are such a case. A memory store request carrying the following line returns a `400` error:

```http
anthropic-beta: managed-agents-2026-04-01,agent-memory-2026-07-22
```

The Claude SDK picks the correct header for each endpoint, so the conflict concerns requests whose headers are written by hand.